# Runbook: quoting the right ID when you escalate a Claude Platform on AWS issue

Two support teams can be involved with Claude Platform on AWS, where Anthropic runs the models and AWS supplies authentication, access control and billing. Every response carries one request ID header for each of them.

| Situation | Header to use | Rank |
| --- | --- | --- |
| Searching AWS CloudTrail or other AWS tooling | `x-amzn-requestid` | Primary |
| Opening a case with AWS support | `x-amzn-requestid` | Primary |
| Opening a case with Anthropic support | `request-id` | Secondary |

**Step 1: reproduce the call and keep the headers.** In the Python SDK, the platform's client is `AnthropicAWS`, which is in beta. Calling through `with_raw_response` returns an object that exposes the headers, and `parse()` then yields the message.

```python
from anthropic import AnthropicAWS

client = AnthropicAWS()

response = client.messages.with_raw_response.create(
    model="claude-opus-5-6",
    max_tokens=1024,
    messages=[{"role": "user", "content": "Hello!"}],
)

ids = {
    "aws": response.headers.get("x-amzn-requestid"),
    "anthropic": response.headers.get("request-id"),
}
print(ids)

message = response.parse()
print(message.content)
```

**Step 2: look up the AWS ID.** CloudTrail indexes `x-amzn-requestid`, so that value is the search key.

**Step 3: interpret an empty search carefully.** A Messages call is an inference operation, and CloudTrail classifies inference as a Data event. The same class holds batch, file, skill, model, user profile, and usage and cost report operations, along with Claude Managed Agents operations other than vaults and webhooks. None of these is logged until someone configures data event logging, which carries additional CloudTrail charges. Check that configuration before concluding that the call never arrived.

**Step 4: file the case.** Give AWS support the `aws` value and Anthropic support the `anthropic` value.